A team comparing languages for a Claude project will want to know what Go covers today. Two things are supported by the Claude API Go SDK: requests to the Claude API, and tool use, which is in beta. One thing is missing, since Anthropic's Agent SDK has no Go version yet. A plan that depends on the Agent SDK therefore cannot be carried out in Go for now, while a plan that only needs Claude to use tools can rely on `BetaToolRunner`.